`cc-plugin-easel` is the name to search for when you want to know whether a Claude Code session has the built-in charts mod. A mod is a plugin made of JavaScript or TypeScript event handlers that change how Claude Code looks and behaves, and this one gives Claude a tool for drawing charts. To look for it, enter this at the Claude Code prompt:

```
/plugin
```

Then open the **Built-in** tab and search for `cc-plugin-easel`. Before Claude Code v2.1.333, run the same search on the **Installed** tab instead.